Building a timeline of a flagged case for a locksmith-training chatbot, a developer finds the entry for the reply that closed it and nothing earlier, although two administrators say they looked at the case that morning.

The gap comes from how Google Cloud logs the Safety Cases API on Claude Models on Google Cloud (Anthropic managed). The compliance routes use two audit log types. Responding to a Safety Case with `POST /v1/compliance/review/cases/{id}/respond` is recorded in Admin Activity audit logs. The four read routes are recorded in Data Access logs, which are off by default:

```
GET /v1/compliance/review/cases
GET /v1/compliance/review/cases/{id}
GET /v1/compliance/review/notices
GET /v1/compliance/review/items/{id}
```

To capture reads as well as replies, the developer turns on Data Access logs and builds the timeline from both log types.